# A tour of the Anthropic configuration directory

The Claude SDK and the `ant` CLI keep their profiles, which are named configuration files, in one directory. The SDK uses `$ANTHROPIC_CONFIG_DIR` first, then `~/.config/anthropic` on Linux and macOS or `%APPDATA%\Anthropic` on Windows. For a profile named `production`, three files matter:

```
<config_dir>/active_config
<config_dir>/configs/production.json
<config_dir>/credentials/production.json
```

**`active_config`** is one line long and holds a profile name. Two commands write it. `ant profile activate <name>` does so directly. `ant auth login` does so in two cases: the login names a profile, or the file is not there yet.

**`configs/production.json`** describes how to authenticate and where to send requests. Its contents are `version`, the `authentication` block, `organization_id`, `workspace_id` and `base_url`. Nothing in it is secret, so it is safe to commit or to build into an image.

**`credentials/production.json`** is the secret half of the pair. It stores `version`, the cached `access_token` and `expires_at`. For interactive sign-in it also stores a `refresh_token`. The SDK writes this file with mode `0600`.

| File | Secret? | Has `version`? |
| --- | --- | --- |
| `configs/<profile>.json` | No | Yes |
| `credentials/<profile>.json` | Yes | Yes |

In both JSON files, `version` is a top-level string in `major.minor` form, for example `"1.0"`. The SDK fills it in automatically. A config written by hand may leave it out, in which case the SDK treats the file as the current version.